While adding a helper to Anthropic's TypeScript SDK, a contractor writes a loop that tries a failed call again. His first draft doubles the wait after each attempt, with no randomness and no upper limit.

A reviewer following the CLAUDE.md of anthropics/anthropic-sdk-typescript would send it back. The guide lists "Retry loops that differ from the client" as a common mistake, and it gives two instructions for avoiding it. Delays should be randomized with `jitter`. They should also be capped, using either `backoff` or `Math.min`.

His draft misses both points. He passes on writing timing logic of his own, randomizes each delay with `jitter`, and then chooses one of the two ways to cap it. `backoff` is already available as one of the hand-written primitives in `src/internal/utils/`, alongside `async-queue`, `promise` and `abort`.